Democratizing AI across all product development teams was the aim of a platform approach that one real estate software company began funding about three years before Anthropic's case study interviewed its Chief Scientist. By then the company had been investing in AI for over five years, beginning with traditional machine learning (ML). That timeline was given by Christfried Focke, Chief Scientist at AppFolio, which later adopted Claude.